Claude Haiku, Claude Sonnet and Claude Opus can be used together inside one application, and many teams do this instead of sticking to a single model. A common split assigns Haiku to user-facing interactions where speed is crucial, Sonnet to the main business logic, and Opus to complex tasks requiring deeper reasoning. Each part of the application is then optimized for its specific requirements while overall cost and performance stay managed.